Something in last week's batch of speed edits made a lab-notebook assistant's summaries worse, but the five edits to its Claude API code went in as a single lump, so the developer can't say which one did it.

Latency work is delivered as one diff per change, so each change's effect can be told apart and each can be reverted alone. Every diff carries a tag: *measured* (timed, and checked on the project's quality eval), *proposed*, or *quality not checked* (timed at most). A diff is committed only when the project's owner says so.

The report that goes with the diffs closes with three sections in order: "Where the time goes"; "What was tried", covering the options looked at and what happened with each; and "What's left, and the next step".